# How to verify a domain and prepare single sign-on in Claude for Government

Members of an agency cannot sign in to Claude for Government until the tenant (the agency's deployment) has two things: a verified email domain and a connection to the agency's identity provider. A tenant administrator sets up both in the setup wizard of the web portal.

1. **Sign in by email.** While single sign-on is not yet connected, tenant administrators use a link sent to their inbox. Enter your email, select **Email me a sign-in link**, and open the link that arrives.
2. **Open the wizard.** Go to the tenant view and select **Resume setup**.
3. **Claim the domain.** On the **Domains** step, begin with the agency domain that appears in your own email address. If it is not verified yet, enter it and select **Claim**. The page displays a DNS record.
4. **Have the record published.** Pass the record to your agency's DNS administrator, who publishes it.
5. **Verify.** When the record is live, select **Verify now**.
6. **Create the provider application.** The **Single sign-on** step lists values for your identity provider. Create an application in the provider and paste in the values that apply.
7. **Finish with your protocol.** The step supports both OIDC and SAML. For OIDC, enter the provider's details and select **Connect**; the connection takes effect for everyone at once, you included, so select **Test sign-in** before signing out. For SAML, open the **SAML** tab and paste the provider's metadata XML.

The emailed link does not go away after single sign-on is connected. Administrators retain it as a fallback, and it works for addresses at a verified domain.